**Q: Our team has both Opus and Claude Fable 5 available and I never know which one to pick. How does JetBrains decide?**

JetBrains CTO Vladislav Tankov drew the line by the kind of problem. In Anthropic's August 13, 2026 interview he said Opus, for which he named no version in that remark, is seen as a workhorse: you can be very sure it will do the work. Claude Fable 5 is the choice when you really need good reasoning, almost need a partner, and aren't sure yourself how to do the task. His example was a rich text editor component that JetBrains had attempted a few times over the years. One of its tech leads decided to implement it, and Claude Fable 5 "almost one-shotted it," meaning it nearly finished in a single attempt.